**Key's exported, package is installed. Shortest blocking smoke test to prove Claude answers?**

Create the synchronous client of the Anthropic Python SDK, call `messages.create` once, and print the text blocks:

```python
from anthropic import Anthropic

client = Anthropic()

message = client.messages.create(
    model="claude-opus-5-6",
    max_tokens=1024,
    messages=[{"role": "user", "content": "Hello, Claude"}],
)

for block in message.content:
    if block.type == "text":
        print(block.text)
```

`Anthropic()` takes the key from the `ANTHROPIC_API_KEY` environment variable. The call names the model, sets `max_tokens` and passes a list of messages with a `role` and `content`. Claude's answer comes back as blocks in `message.content`, so keep the `block.type == "text"` check in front of any read of `block.text`.